**Attaching groups to RelativityOne workspaces**

Controlling which groups are attached to a RelativityOne workspace is covered by three tools available through Claude. `relone_list_workspace_groups` is the listing tool, `relone_add_workspace_group` handles adding, and `relone_remove_workspace_group` handles removal. They belong to Relativity, a Claude marketplace plugin whose listing says it can "Stand up matters, manage workspaces, govern access, and analyze usage in RelativityOne."